# Troubleshooting Update User Profile requests on the Claude API

These checks apply to `POST /v1/user_profiles/{user_profile_id}`, the beta endpoint that edits a user profile (the Claude API's record of an end-user or company that a platform serves).

**A `null` inside `external_user_details` is rejected.** This parameter carries details about the entity as the platform states them, and a value that has been set cannot be cleared. Send a replacement value, or omit the field to keep what is stored.

**`external_user_details` is not accepted at all.** Inspect the `anthropic-beta` header. The parameter is unavailable under the legacy `user-profiles-2026-03-24` and `user-profiles-2026-08-18` beta headers.

**`policy_attestations` does not go through.** Three conditions must hold. The request needs the `platform-efs-attestation-2026-11-05` beta header. The platform must be one that Anthropic has approved to send attestations. Every key must be an attestation key that Anthropic has published, for example `efs_edc_20261119`; any other key is rejected.

**Part of a stored attestation disappeared.** The set of attestations is merged by key, but the value under a key, which says how the platform established the attestation, is replaced whole. Send the complete value each time.

**An attestation is still present after being left out.** Omitted keys are unchanged. Withdraw one explicitly:

```json
{"policy_attestations": {"efs_edc_20261119": null}}
```

**Metadata may be too large.** Compare it with the limits: 16 keys at most, 64 characters per key and 512 characters per value.

**The name may be out of range.** `name` is optional and accepts a string or null. A string needs at least 1 character and at most 255. Sending `name` replaces the stored name, and omitting it keeps the name unchanged.